World Wide Technology (WWT) developed a new way for business teams and IT to work together after rolling out Claude, according to Anthropic's case study. Business teams prototype the tools they need in Claude, and IT takes the ones that prove themselves and hardens them into enterprise applications. Greg Schloemann, VP in WWT's AI Transformation Office, said that letting the people who own a process build it first shows IT how the work really runs.